Before depending on two particular features of Claude Models on Google Cloud (Anthropic managed), a developer has some checking to do. In one case a specific page decides: if the API tracing docs page names the platform, OpenTelemetry tracing of API spans (destinations) can be relied on, and otherwise it can't. In the other case nothing has been verified either way, so unless its docs page names the platform, a test comes first; that feature is thinking block-binding controls.